A technical recruiter keeps every candidate in one hiring system and wants her AI assistant connected to it. She searches the assistant's ready-made connections for a hiring tool and finds none.

Her search was accurate. The HR plugin in Anthropic's knowledge-work-plugins repository has a category for this kind of software, ATS (applicant tracking system), but includes no server for it. The plugin lists four options instead: Greenhouse, Lever, Ashby and Workable.

Plugin files refer to the category with the placeholder `~~ATS`, which stands for whichever ATS the user connects. The plugin is tool-agnostic, so its workflows are written for the category rather than for one product, and any MCP (Model Context Protocol) server in that category works. If her team recruits in Ashby, she connects an MCP server for Ashby, and `~~ATS` in the plugin's files then means Ashby.